An app that already registers a global OpenTelemetry tracer provider will see spans from Anthropic's SDK among its exported traces once it upgrades the google-cloud-sdk package, unless tracing is turned off. A span records one operation within a trace, and the SDK creates its spans with the provider that the app registered. This comes from native OpenTelemetry tracing support in the client, added on 2026-10-14 in release 0.1.0 of that package in Anthropic's TypeScript SDK (anthropics/anthropic-sdk-typescript). Either the client option `openTelemetry: false` or the setting `ANTHROPIC_OPEN_TELEMETRY=false` switches it off.